**The LSEG Financial Analytics Plugin: an overview**

Anthropic's GitHub repository anthropics/financial-services includes a partner-built plugin, kept under `plugins/partner-built/lseg`, called the LSEG Financial Analytics Plugin. Its purpose is to price bonds, analyze yield curves, evaluate FX (foreign exchange) carry trades, value options and build macro dashboards, all with LSEG financial data and analytics.

The design rests on orchestration. LSEG offers its financial analytics as MCP (Model Context Protocol) tools, and the plugin packages those tools into 8 high-level workflows for common financial analysis tasks. A user does not call the tools one at a time, because each command orchestrates 4-5 tools into a cohesive analysis.

Each workflow is started with a slash command. The eight commands are:

```
/analyze-bond-rv
/analyze-fx-carry
/research-equity
/analyze-swap-curve
/analyze-option-vol
/review-fi-portfolio
/macro-rates
/analyze-bond-basis
```

Behind every command is a corresponding skill, which supplies deep domain knowledge for that kind of analysis.

The data and analytics arrive through the LFA MCP Server, to which the plugin connects. That server covers nine domains: Bond Pricing, FX Pricing, Curves, Swaps, Options, Volatility, Quantitative Analytics, Time Series and YieldBook. The complete tool reference is in the plugin's `CONNECTORS.md` file.

The repository states that nothing in it constitutes investment, legal, tax or accounting advice, and that users are responsible for verifying outputs.